The response from `POST /v1/organizations/workspaces/{workspace_id}/rate_limits/{rate_limit_id}`, the call in Claude's Rate Limits API (Admin API) that sets or clears a workspace's overrides, already reflects what the request changed. This holds even in cases where a request to the workspace list endpoint, `/v1/organizations/workspaces/{workspace_id}/rate_limits`, sent right afterward doesn't show the new values yet. The update's returned entry is therefore the place to read the overrides that result from the change.